**Organization settings that hide `/web-setup`**

An Enterprise organization with Zero Data Retention enabled, or with the HIPAA configuration applied, has `/web-setup` hidden in the Claude Code CLI. That command is the terminal route for connecting GitHub to cloud sessions. A separate case shows this reply on submitting it:

```text
Cloud sessions are disabled by your organization's policy
```

Versions earlier than v2.1.268 answered `Unknown command: /web-setup` there. The reply means that your organization has turned off the policy `allow_remote_sessions`.